**`get_content_statistics` and `get_usage_statistics`**

`get_content_statistics` and `get_usage_statistics` are two tools of Claude's bioRxiv connector, the integration that gives Claude access to the bioRxiv and medRxiv preprint servers. Together they provide platform-wide metrics over time on submission volumes, cumulative growth, abstract views, full-text views and PDF downloads.